**Q: If my cached MCP `tools/list` result still has time left on its TTL, it's safe to keep using it, right?**

Not always. Once a `list_changed` notification arrives, a Model Context Protocol (MCP) client should treat the cached list as stale, even though its TTL (time to live) hasn't expired. The notification takes priority over the remaining time.

More broadly, caching is guided by two hints, `ttlMs` and `cacheScope`. They come with each list result (such as `tools/list`), each `server/discover` result and each `resources/read` result. Follow both hints as the MCP specification's caching utility defines them, and stop trusting a cached list as soon as `list_changed` comes in.